A failed session's debug log now remains on the runner host, unless `--remove-session-state` is set, because Claude Code 2.1.319 dropped the self-hosted runner's upload of that log at the end of a session. The release also gave every repository in a session a separate folder: when a name is already in use in the session, a suffix such as `-2` or `-3` is appended. That folder change applies to `CLAUDE_RUNNER_CHECKOUT_PATH`.